The supplier-quote-request skill of the Claude for Manufacturing plugin tracks each supplier under one of six statuses. `drafted` means a draft was shown and, as far as the skill knows, not sent. `sent` means the buyer said they sent it, on the date they gave. `responded` means a bid is ingested at step 11, with its source. `declined` means the supplier said in writing that they will not bid, and that is cited. `no response` means past the due date with nothing received, which is not declined. `extended` means the buyer gave a new due date, and both dates are recorded.